Details given to an AI can end up in four places, and the information travels through them after it is shared. Someone who wants to see that path traced out can watch the Claude Academy video that shows it, a 5-minute tutorial called "What does AI know about me?"